A candidate latency lever on Claude Platform is any feature, model or setting that could shorten a wait in one of five ways: fewer calls, a shorter time to first token (TTFT), fewer output tokens, faster output, or less time outside the model. The release notes and the features overview are the pages to scan for new ones. In the release notes, the relevant entries are those dated since the release of the model the code currently runs.